Dana, a machinist, has Autodesk Fusion open and Claude Desktop installed, and she has read that something must be switched on before Claude can work on her fixture design. She cannot tell whether the switch is in Claude or in Fusion.

The switch is inside Autodesk Fusion. The Fusion MCP server, which connects Claude to a live Fusion session so that Claude can send tool requests and model in real time, is enabled at this path:

Preferences > General > API > Fusion MCP Server

Dana opens Preferences in Fusion, goes to General, then API, and enables Fusion MCP Server. Enabling it is one of three requirements for the Autodesk Fusion plugin in the Claude marketplace. The other two are that Fusion is installed and running locally and that Claude Desktop is installed and configured with the correct port.